**Q: I've been doing demand gen for years, and I assume the campaign-plan skill in Anthropic's Marketing plugin just splits channels into paid and organic. Does it?**

A: It uses three groups rather than two. The campaign-plan skill in Anthropic's Marketing plugin sorts marketing channels into owned, earned, and paid:

- **Owned** covers the blog, email, the website, and social media profiles.
- **Earned** covers PR, influencer partnerships, guest posts, and community engagement.
- **Paid** covers search ads, social ads, display, sponsored content, and events.

Events and sponsored content sit under paid, while influencer partnerships sit under earned. The skill tells Claude to consider channels from these groups when it writes the Channel Strategy section of a campaign brief.